In a recipe-planning app, users paste links to cooking blogs and ask for a shopping list. The developer's current workaround is a small script that downloads each page and glues the text into the prompt sent to the Claude API. It is one more component to maintain.

Claude Platform offers the web fetch tool for this job. Web fetch retrieves and reads content from specific URLs, so live web content is added to Claude's context. Here the address is already known, which is the case the tool is meant for. As a server tool, it is executed by the API: the call appears as a `server_tool_use` block whose `id` starts with `srvtoolu_`, and the app sends back no `tool_result` for it.

The basic version is `web_fetch_20250910`. To limit it to chosen blogs, set `allowed_domains` on the tool object using bare domains such as `example.com`, since an entry containing a path never matches a web fetch URL.